Suppose a finance team is building a monthly spend report for its Claude organization and cares about token counts and costs, with no interest in lines of code written or the number of active users. Anthropic separates that token and spend data from product analytics, which describes how people use Claude products. The team's need points to the Usage and Cost Analytics API, and this holds whether the organization runs on the Claude Console or on Claude Enterprise.